**I'm nervous about redeploying. What makes a repeat `setup init` swap out my MCP tunnel's token?**

A changed `--token-version` triggers it. For MCP tunnels on Claude Platform (research preview), that flag is a change-detection string: when you re-run `setup init` with a new value, the tunnel token is rotated. The flag has no default of its own. The Helm chart and the Compose example both pass `1` as the initial value, so a deployment built from either starts there. Moving to another value, such as `2`, requests a rotation:

```bash
docker compose run --rm setup init --token-version 2
```

Before redeploying, check whether the value differs from the previous run, and change it only when you want a new token.